**Q: Quick one. Is `cache_control` a request parameter or something that goes inside the content? Python SDK for the Claude API.**

It can be either, and the location decides the mode of prompt caching. Passed as a top-level argument of `client.messages.create`, it turns on automatic caching, which is the recommended approach. Written as a key inside an individual content block, it gives manual caching of that block. The basic value, `{"type": "ephemeral"}`, is identical in both spots.

```python
# Automatic (recommended): top-level argument
client.messages.create(
    model="claude-opus-5-6",
    max_tokens=16000,
    cache_control={"type": "ephemeral"},
    system=style_guide,
    messages=[{"role": "user", "content": "Check this paragraph"}],
)

# Manual: key inside a content block
client.messages.create(
    model="claude-opus-5-6",
    max_tokens=16000,
    system=[{"type": "text", "text": style_guide, "cache_control": {"type": "ephemeral"}}],
    messages=[{"role": "user", "content": "Check this paragraph"}],
)
```